**When I recolor an existing rectangle through XML, does the fill color I set also control the outline?**

It doesn't, because the border has a color of its own. The filled-rectangle pattern in the Pitch Agent plugin's pitch-deck skill (anthropics/financial-services) places both inside `<p:spPr>`:

```xml
<a:solidFill>
  <a:srgbClr val="E67E22"/>
</a:solidFill>
<a:ln w="12700">
  <a:solidFill>
    <a:srgbClr val="D35400"/>
  </a:solidFill>
</a:ln>
```

The first `<a:solidFill>` paints the body of the shape. The `<a:ln>` element defines the border, with a separate `<a:solidFill>` nested in it. Its `w` attribute is the border width, and 12700 EMUs equals 1 point. Both colors shown are placeholders, so replace them with your template's brand colors.